**Pre-launch checklist: which editor failures must we handle?**

*Tech lead here. Our integration of Claude's text editor tool works on the happy path. Before shipping, I want a list of failure modes for QA.*

Four common cases belong on the list for `str_replace_based_edit_tool`:

1. **File not found:** Claude tries to view or modify a file that doesn't exist.
2. **Multiple matches:** a `str_replace` command's old text occurs at more than one location.
3. **No match:** the old text of a `str_replace` command occurs nowhere in the file.
4. **Permission errors:** creating, reading or modifying a file is blocked.

The handling is identical across all four. Your application, which runs this client-side tool, returns a `tool_result` block containing an appropriate error message and `"is_error": true`. QA can trigger each case and confirm both the message and the flag.